A consumer, in the handoff contracts of the Claude for Manufacturing plugin (anthropics/claude-plugins-official), is the skill that takes in structured data emitted by another skill. The contracts entitle the consumer to know which of its inputs the producing skill read and which ones it inferred. The entitlement follows from the consumer's own obligation: it has to state that distinction in the output it writes.